Zero on every row would be a remarkable response time. The developer of an ad-copy generator for small shops knows his Claude calls take seconds, so the latency column in his eval report can't be right.

In the claude-api skill's full eval report viewer, produced by `build-report.mjs`, each perf column (a performance measurement, such as latency or cost) should carry a non-trivial value. A column full of `0`, or full of `$0.000` where the value is money, means the eval runner didn't emit that field. The zeros are not measurements and shouldn't be used to compare versions of the app.

The repair belongs in the runner, the script that runs the app against each input. He makes it emit the missing field and rebuilds `report.html` from `.claude/hillclimb/<flow>/`, then scans the remaining perf columns for the same pattern.